# Decision guide: how the k12-lesson-differentiation skill finds the lesson to adapt

The `k12-lesson-differentiation` skill, in Anthropic's GitHub repository anthropics/k12-teacher-skills, adapts an existing lesson for students below, at and above grade level. Step 1 tells Claude to work out where that lesson is, and the answer decides the next move.

| Where is the lesson? | Scenario | What Claude is told to do |
|---|---|---|
| Earlier in the conversation | A | Use it directly and do not ask again. |
| Uploaded by the teacher | B | Read it first. If it is unreadable, say so and ask for a re-share; never silently fabricate. |
| Linked by URL | B2 | Fetch and read it. If the fetch fails, ask for a paste or upload. |
| Named by curriculum position or title (math or science only) | B3 | Treat Step 1 as complete and go to Step 2, where `find_curriculum_lessons` retrieves the materials. Do not ask for an upload or link. |
| Not present | C | Ask the subject reference file's clarifying question before proceeding. |

**Does the link point at something larger than one lesson?** A fetched link arrives in the conversation whole, so a module or unit teacher edition will not fit. Claude is to work from what the request says about the lesson and confirm the specifics with the teacher. Topic, grade and standard carry enough to build from.

**Is the lesson now in hand?** Standards grounding still has to happen. When the Learning Commons Knowledge Graph connector is available, Step 2 has Claude follow the subject's part of `references/learning-commons-kg.md` and call the graph before drafting. Skipping that call is a critical failure under every scenario, because retrieving the lesson never satisfies Step 2.